**Case study: the quickest row that could not be reported**

An engineer finishing a measured latency search, an eval-based comparison of many speed changes to a Claude API workload, sorted the results by the chosen wait. The figures are illustrative. The baseline (the current setup) costs $0.10 per task and the cost limit is $0.14. Each row is a configuration, meaning a model, effort and thinking choice, plus the changes it carries.

| Row | Wait | Cost per task | Note |
|---|---|---|---|
| A | 3.0 s | $0.12 | projected from another model's gains |
| B | 3.4 s | $0.11 | under the quality bar |
| C | 3.6 s | $0.17 | clears the bar |
| D | 3.9 s | $0.13 | clears the bar |
| E | 4.8 s | $0.09 | clears the bar |

Row A had never been run. Its wait came from applying improvements seen on a different Claude model, which gives an estimate only. A stack of changes has standing once that exact configuration is measured, so A was set aside until then.

Rows B and C failed eligibility. An eligible row clears the quality bar by the search's written decision rule, respects any limit on the second wait (another wait tracked beside the chosen one), and costs no more than the limit. B missed the first test and C the third. D and E passed all three.

That left E as the result at no more than today's cost, showing what the changes deliver with nothing added to the bill. D was the fastest within the limit. The gap of 0.9 seconds, for $0.04 more per task than E, is what the extra spending buys.